**Startup warning for `--allowedTools`, `--disallowedTools` and `--tools`**

The `--allowedTools`, `--disallowedTools` and `--tools` options of Claude Code, Anthropic's terminal-based agentic coding tool, take values made up of entries. Version 2.1.326 added a check on those values. When any entry in one of them doesn't look like a complete rule, Claude Code shows a warning at startup. The warning covers all three options.